Losing every change made since an old backup is the price of returning a self-hosted Claude Managed Agents server to a release older than dynamic workflows, once a certain event has happened. The backup must date from before that event, because such releases no longer start on the database afterward. The event is the first workflow run, the background execution of an agent-written script, and a failed run counts. To avoid it, turn off dynamic workflows (beta) before any run starts.